An engineer at a smart-home device maker is sketching a checkpoint system so that a log job interrupted halfway can resume from the exact page where it broke. She also wonders what a six-hour outage would cost.

A scheduled read of Security posture activities from the Compliance API Activity Feed needs no such checkpoint. When a request still fails after the retries recommended for Compliance API errors, the job simply ends the run. The following run reads its full 4-hour look-back window from the beginning, and deduplication on the activity `id` drops whatever the failed run had already stored.

A six-hour outage is longer than that window. When runs fail or stop for more than 4 hours, the next daily re-read, which is the same loop run once a day over 15 days, reads the activities those runs missed.